Ask why the old code forced a tool, and the replacement on Claude Fable 5.2 follows. When the goal was merely JSON that validates against a schema, switch to JSON outputs. When the goal was a real tool call, say which tool to use in the instruction, leave `tool_choice` on `auto`, and get schema-conforming calls by marking the tool `strict: true`. Both JSON outputs and `strict` are unavailable for this model in an organization with customer-managed encryption keys. The rewrite is necessary because Claude Fable 5.2 rejects forced tool choice with a 400 error.